Token count, tool uses and duration started appearing as metrics in Task tool results with Claude Code 2.1.30, a release of Anthropic's agentic coding tool. In the same version, `/model` stopped waiting in a queue and began running at once, and the config gained a reduced motion mode. For users who want Claude's help troubleshooting the session they are in, 2.1.30 introduced the `/debug` command.